**How to pull tickets for the review-reputation skill**

These steps describe what the review-reputation skill in Anthropic's Small Business plugin tells Claude to do with HubSpot, a CRM, and Zoho Desk, a support desk.

**With HubSpot**

1. Fetch open tickets, recently closed tickets and any feedback submissions.
2. If the ticket count is zero, accept it. A new or small portal can legitimately have none, so record the result and move on:

```
HubSpot tickets: 0
```

3. Flag a connector problem only when authentication itself fails.

**With Zoho Desk**

1. Call `getTickets` for the window, the date range that the run covers. Set `receivedInDays` to 30 or 90 to match that window, and sort by `recentThread`.
2. Request any extra fields with `fields`. The skill notes that `getTickets` rejects an `include` parameter.
3. Look through the subjects. For each ticket whose subject reads as a complaint, call `getThreads` to obtain the customer's verbatim wording.
4. Call `getTicketsMetrics` to get the open, overdue and on-hold counts that appear in the report's header.
5. Add open tickets with priority High to the Disputes and tickets count. The skill says they belong there, not only in the theme list.

Two of the Zoho Desk rules depend on a ticket's attributes, and they look at different ones. The subject line determines whether Claude reads a ticket's threads, while open status combined with priority High places a ticket in the Disputes and tickets count.